Claude Code Projects (public beta on Pro, Max, Ultra, Team, and Enterprise) isn't the best fit when every task needs your machine, for instance a local database, a device emulator, or an API behind your VPN. Use a local session then, or agent view to run several at once. Two cases still suit a project: if the work needs only local files, upload them, and if just an occasional task needs a local database or tool, ask Claude to run that task's thread on your computer.